**Claude Sonnet 5 in Claude Code**

Claude Sonnet 5 was introduced as the default model in Claude Code with version 2.1.197 on June 30, 2026. It came with a native 1M-token context window and promotional pricing of $2/$10 per Mtok (million tokens) through August 31. Access to Claude Sonnet 5 required updating Claude Code to version 2.1.197.